Dynamic routing for maximum availability and guaranteed routing through specific geographic regions are the two behaviors available for Claude traffic on Amazon Bedrock's `bedrock-runtime` endpoint. The first comes from global endpoints, selected with the `global` prefix on the model ID. The second comes from regional endpoints, whose prefixes carry a geography's name, for example `jp` (Japan) or `au` (Australia). Check what a given model offers, since the available endpoint types vary by model.